**`ToolResultContent.content` (MCP)**

The required `content` field of a Model Context Protocol (MCP) `ToolResultContent` is typed `ContentBlock[]` and holds the unstructured result of a tool use in sampling. Its format is the same as `CallToolResult.content`, and it can include text, images, audio, resource links and embedded resources. `ToolResultContent` is deprecated as of protocol version 2026-07-28 (SEP-2577) and remains in the specification for at least twelve months.